An onboarding flow that fires a customer-billed request right after saving a new Linked billing (beta) connection may see that request refused. New connections can take about 10 seconds to start working, counted from the code exchange. The Claude API's code for the refusal is `user_profile_billing_not_authorized`, and the remedy during those first seconds is to send the request again once they have elapsed.